**Q: Checking my reading of anthropics/commerce-agents: the notice that goes with fenced third-party content is written once in the static prompt rather than repeated with each tool result. Correct?**

Correct. The reference agents wrap third-party content in a fence, which has a label and a notice. The notice appears once, in the static prompt, and nothing untrusted is placed in it. Both the label and the notice are constants defined per role: the shopping agent uses `STOREFRONT_FENCE` in `shopping_agent/fencing.py`, and the merchant agent uses `MERCHANT_FENCE` in `merchant_agent/fencing.py`. Individual tool results are wrapped in the role's label by `Fence.fence_payload`.